Does turning on reasoning rule out tools? On the Claude API it does not: a request may carry both `thinking` and `tools`, so Claude Opus 5.6 can weigh which tool to pick and what its output means. A developer adding this to an agent has two things to check. The follow-up request has to return the last assistant message's `thinking` blocks, and the chosen `tool_choice` has to be one the thinking mode supports, since manual extended thinking permits no forced call. The combination is known as thinking with tool use.